Priya leads a three-person integrations team at a staffing firm, and her manager has asked what kinds of things could be built on top of the company's Zoom Phone setup before they commit to a quarter's roadmap. She wants a menu of proven shapes for the work rather than a blank page.

The partner-built Zoom plugin for Claude, kept in Anthropic's knowledge-work-plugins GitHub repository, gives her one. Its Zoom Phone skill contains a high-level scenarios file with eight integration patterns: a Smart Embed CRM softphone, click-to-call from a lead table, SMS follow-up automation, a call disposition and notes pipeline, a real-time supervisor dashboard, call history modernization, call handling admin automation, and a blended Phone + Contact Center journey. Each entry describes the pattern in a sentence, and most name the Zoom mechanism involved, so Priya can match her manager's wishes to a pattern. The file lives at `partner-built/zoom-plugin/skills/phone/scenarios/high-level-scenarios.md`.